Build variance outweighed scoring noise in one eval hill-climb, a loop of editing a Claude-powered app and re-running a fixed eval. There the tuned prompt generated the artifact that was scored. Rescoring an existing build carried noise near ±1.4 on the train mean, the average over the cases used while iterating. Three builds from the same prompt, however, spanned ~7 points. Since every edit had been measured against just one baseline build, the loop could not distinguish any of them from the default.